**Access lists that change after an srt grant**

Access lists can change after Anthropic Sandbox Runtime (srt) on Windows (alpha) writes its profile read grant. If an exclusion that srt could not deny has since become readable to the sandbox account, the next session start shows it as `unprotected`; if it has since become possible to deny, the grant's next run writes the deny. Undeniable exclusions do not make the grant incomplete, a state that only an interrupted run produces. The fresh look at each such exclusion comes from `srt-win profile status`.